A developer on a real-estate listing writer has been burned by automated upgrades before: a large diff appeared with no reasons attached, and nobody knew what to test before release. Now the product needs a newer Claude model.

The `claude-api` skill's `migrate` subcommand, available in Claude Code, addresses both complaints. He runs:

```text
/claude-api migrate this project to the latest Claude Opus model
```

While the skill edits, it explains what it is changing and why. At the end it produces a checklist of items he should verify himself. The list typically covers integration tests, prompts that control length, and new baselines for cost and rate limits.

For this product, that means rerunning the integration tests, rereading the prompt that keeps listings short, and measuring cost and rate limit usage again on the new model.